A program manager asked Claude for a roundup of launch risks. The reply covers engineering but says nothing about legal or support, and it arrived as paragraphs when she pictured a table.

These are two separate problems, and Claude Tag has a fix for each. For incomplete work, she asks which sources or channels Claude searched. It may have been blocked from some sources she wanted used, or it may have stopped the task early.

```
@Claude which sources and channels did you search for this roundup?
```

The format mismatch points to an unclear request. She replies with a rewrite that covers what she wants, the form it should take, what to prioritize, and where to look.